# Project tags in the Claude Admin API: the six endpoints and their limits

A project tag pairs a tag key with a value on a Claude project. Managing these tags through the Admin API is a beta feature, and its beta header is `ce-project-tags-2026-10-09`. Every path below is relative to `https://api.anthropic.com/v1/organizations/apps`.

Four endpoints deal with tag keys and their lists of values, and two deal with the tags on a single project:

| Purpose | Endpoint | Request |
| --- | --- | --- |
| See all tag keys | List Project Tag Keys | `GET /project_tag_keys` |
| See one tag key | Get Project Tag Key | `GET /project_tag_keys/{project_tag_key_id}` |
| See a key's values | List Project Tag Values | `GET /project_tag_keys/{project_tag_key_id}/values` |
| Extend a key's list | Add Project Tag Value | `POST /project_tag_keys/{project_tag_key_id}/values` |
| Read a project's tags | Get Project Tags | `GET /projects/{claude_project_id}/tags` |
| Set or remove a project's tags | Update Project Tags | `POST /projects/{claude_project_id}/tags` |

None of them creates a tag key or a project, because the Admin API can't do either. Configuring keys is also outside the API. An organization owner opens `https://claude.ai/admin-settings/tags` to archive or restore a key or one of its listed values, to switch a key between **Predefined values only** and **Any value**, to make a key required on newly created projects, and to allow a key on chats and sessions or require it on new ones.

Four numeric limits apply. An organization can have 64 active tag keys, and each key's list can hold 250,000 active values. One request to set tags can name 64 tag keys, and removals count toward that number. When the request is finished, the project can carry at most 16 tags, a total that includes tags whose key is archived.